**Which flags turn on early start in the tool runner, and what changes in my loop once they're set?**

Pass both options to the tool runner: `stream=True` and `run_tools_eagerly=True` in Python, or `stream: true` and `runToolsEagerly: true` in TypeScript. By default the runner waits for Claude's response to end before running a turn's calls. With early start, a call to the SDKs' browser or computer toolset (both beta) can begin while the response is still streaming. With `stream` on, each pass through your loop gives you a stream instead of a message.

A call that has started can't be taken back. If the response is then cut off, at `max_tokens` for example, or your loop stops early, the action still happens and Claude never reads its result.